**Does repository skill discovery work with your own worker?**

Repository skill discovery depends on which environment a Claude Managed Agents (beta) session uses. A cloud environment, where Anthropic runs a fresh Linux container for each session, includes it. A self-hosted sandbox, where a worker program that you run carries out bash and file tool calls on your infrastructure, does not. The loss is limited to this discovery feature: your skills themselves carry over when you switch to a self-hosted sandbox.